# Troubleshooting: a refusal came back although `fallbacks` was set

**Applies to:** server-side fallback, in beta on the Claude API and on Claude Models on Google Cloud (Anthropic managed), with the header `server-side-fallback-2026-07-01`. The feature has the API retry a refused request on another model and return one response.

**Symptom.** The request set `fallbacks`, but the response is a refusal and the next model never ran.

**Diagnosis.** Six situations stop the handover. In each one, you receive the previous model's refusal, and no later entry in `fallbacks` is tried. Read `stop_details.recommended_model` to narrow the cause.

If the field names the fallback model, that model was rate limited or overloaded.

If the field is `null`, check these five causes:

1. A workspace rate limit of 0 blocks the fallback model.
2. The refusal belongs to an excluded category.
3. Default routing has no model for the refusal's category.
4. The response was streaming and a tool-use block was still open.
5. The declined output was a compaction summary.

Two kinds of request need further checks. When the request is on a message thread, the API might skip a fallback model. When the request has a schema, through structured outputs or strict tool use, a separate set of cases can also leave the refusal standing.

**Why the error logs show nothing.** A 429 or 529 error from the fallback model isn't passed to you, so searching for those status codes won't reveal a rate-limited or overloaded fallback. The refusal takes the error's place, and `recommended_model` is the trace that it leaves. Server errors that happen later behave differently: once the fallback model's attempt has started, a server error is returned just as it would be on a direct request.